Yuki has written the `<iframe>` that shows her document editor inside her MCP App, and now she needs to tell Claude which website the frame will load. She can't find a place for this in the view's HTML.

The declaration for an embedded site belongs on the remote MCP server. She adds one entry for each `<iframe>` origin to `_meta.ui.csp.frameDomains` on the view's `ui://` resource. The `_meta` object goes on the content item that her `resources/read` handler returns. This one declares a single origin:

```json
{
  "_meta": {
    "ui": {
      "csp": {
        "frameDomains": ["https://editor.example.com"]
      }
    }
  }
}
```

If the view (one rendered instance of the app's UI in Claude) later frames a second origin, that origin needs its own entry. Claude still has to allow each declared origin for her connector before the site loads.